**How much does each prompting technique actually help for ticket classification with Claude?**

Anthropic's Claude Cookbook guide "Classification with Claude," published May 19, 2024, measured this on an insurance support ticket classifier with 10 categories and a test set of 68 tickets. Accuracy rose with each step:

- Random baseline: about 10%
- Simple prompt: about 70%
- RAG, meaning similar labeled training tickets are retrieved and placed in the prompt as few-shot examples: 94%
- RAG plus chain-of-thought, where Claude reasons step by step before choosing a label: 97%

Retrieval produced the jump from roughly 70% to 94%, and the reasoning step added three more points. All four figures describe that one 68-ticket insurance test set.